René runs a small bakery and wants Claude's help with menus and supplier emails. His card has plenty of money on it and works at the shops, yet his Claude purchase was declined. When entering his address he had typed quickly and dropped the accent from his street name.

That small omission may be the cause. The billing address associated with a payment method for Claude has to match the address on file with the bank. Even minor discrepancies, such as a missing accent mark or a misspelled street name, can trigger a decline.

René should compare the address that his bank holds with the one attached to his Claude payment method, character by character, and correct any difference in spelling or accents before paying again. If the card is declined with a matching address, his issuing bank may be able to tell him why.